**Q: I'm new to the Anthropic Terraform provider and spotted something called `anthropic_service_account` in the list of data sources. What does it actually represent?**

It represents a service account, which the provider's documentation defines as a "named non-human identity within the caller's organization." The identity has a name, it doesn't stand for a person, and it lives in the Anthropic organization of whoever is making the call. Because `anthropic_service_account` is a data source, you use it to look up a service account by its ID and read its details into your configuration:

```hcl
data "anthropic_service_account" "example" {
  service_account_id = var.service_account_id
}
```

The provider, installed from the address `anthropics/anthropic`, is in public beta, so breaking changes may require updates to your configuration.